`ZOOM_ACCOUNT_ID` is a standard `.env` key in the OAuth environment variables reference of the Zoom plugin for Claude, which is part of the `partner-built` directory in Anthropic's `knowledge-work-plugins` repository. The reference says that the key is used for the account-level token grant and is required for Server-to-Server (S2S) OAuth. Its value is found in Zoom Marketplace, in the Server-to-Server OAuth app credentials.